`ghe_configuration_updated` (an admin updated a GHE configuration) and `gitlab_configuration_updated` (an organization admin updated a self-managed GitLab configuration) follow the same recording rules in the Compliance API. Pairs of previous and new field values are recorded only for the settings that changed in the update. Secret credentials are never recorded. The activity returned by `GET /v1/compliance/activities` shows only whether they were replaced.